**Q: Can I control what shape Claude Code's explanations come in? And can I avoid repeating that request in every prompt?**

Yes to both. For a single answer, name the format, length, or audience in the prompt so the explanation fits how you plan to use it:

```text
explain how the payment retry logic works as an HTML page with a diagram, then open it in my browser
```

That request asks for a specific format, an HTML page with a diagram, rather than leaving the choice open. An audience works too, such as opening with "I am a PM." If you want one format to be the default for every response in Claude Code, set an output style instead of restating the format each time.